**Q: My understanding is that Claude Desktop stays on the Stable channel unless I change something myself. Is that right?**

Yes. When Anthropic added the Latest release channel to Claude Desktop on November 17, 2026, Stable stayed the default. Latest, the channel with more frequent builds that carry fixes and improvements sooner, is opt-in, so you receive its builds only after choosing it yourself by setting the release channel to Latest in the desktop app's settings. If you leave that setting alone, the app continues on Stable and does not pick up Latest builds, which Anthropic notes can be less reliable.